A general counsel choosing a contract tool asks which Claude model finds the issues that matter and finds them every time. Jordan Weir, Senior Engineer at Spellbook, gave his team's experience from its consistency testing. Of Claude Fable 5, which Spellbook uses as its evaluation oracle, he said: "Fable calls out more important issues, and for the issues it calls out, it calls them out far more consistently than any of the other Opus models." He added that it "has a lower time to first issue," meaning the first flagged problem arrives sooner, "and it's just generally a better result." Weir also praised an earlier release, saying "Opus 4.6 last year was absolutely groundbreaking." These are Weir's assessments of how the models behaved on Spellbook's contract reviews.